**What activates an MCP-served skill**

Three steps turn an Agent Skill served over MCP into an active one: checking its content against the skill's entry, obtaining user approval where required, and opening the window during which the host acts on the skill. SEP-2640, the Final Skills Extension created 2026-04-23, assigns them to the host's skill-loading path and makes that path the only activator. Retrieving the bytes of `SKILL.md` is not enough. Those bytes, like every skill file, come from ordinary `resources/read`, which has no special behavior for skills.